**Why does Anthropic think AI matters so much for old COBOL systems? What's the core argument?**

Anthropic's article "COBOL Modernization with AI: Breaking the Cost Barrier" makes an economic case. Legacy code modernization, it argues, stalled for years because understanding the old code cost more than rewriting it. An organization had to pay heavily just to learn what its COBOL did before any new code could be written. In Anthropic's words, "AI flips that equation," since AI can automate much of the analysis that used to dominate the cost. The practical claim that follows is about time: Anthropic says that teams using AI can modernize a COBOL codebase in quarters instead of years.